Two staff members at an animal shelter disagree about their Instagram adoption videos. One believes that opening on the dog's face works best, and the other prefers opening with a question on screen. Each keeps pointing to whichever past video supports their view, and they want a fair way to settle it.

The `reels-creative-experiment` skill plans such a test. It belongs to Instagram Reels Skills - Automations.app, a Claude marketplace plugin of 12 instruction-only skills. The skill plans a bounded comparison of hooks, pacing, format or CTA (call to action), using matched evidence and pre-agreed decision rules.

The shelter's dispute is about hooks, the openings of the videos. Matched evidence takes the place of their hand-picked examples, and pre-agreed decision rules mean that the two settle how to judge the result in advance.